`permissions.blockReadsOutsideWorkingDirectories` in Claude Code (v2.1.257 or later) hides your home directory from sandboxed commands, but Claude Code re-opens global git configuration so that `git` retains your identity and settings. The re-opened files are `~/.gitconfig`; the `config`, `ignore`, and `attributes` files under `$XDG_CONFIG_HOME/git`, whose default location is `~/.config/git`; and any files your global configuration names through `[include]`, `[includeIf]`, `core.excludesFile`, or `core.attributesFile`. Two credential files are left out of the re-open and remain blocked: `~/.git-credentials` and `$XDG_CONFIG_HOME/git/credentials`.